**Q: Can I paste my SSH clone address, or the HTTPS one ending in `.git`, when attaching a repo to a Managed Agents session?**

Neither form is the right one. The `github_repository` resource in a Claude Managed Agents session (beta `managed-agents-2026-04-01`) takes its `url` in the plain `https://github.com/{owner}/{repo}` form, with no `.git` suffix and no SSH form. In the Python SDK, an entry in the session's `resources` list looks like this, where `GH_TOKEN` holds your GitHub token:

```python
{
    "type": "github_repository",
    "url": "https://github.com/anthropics/claude-cookbooks",
    "authorization_token": GH_TOKEN,
    "checkout": {"type": "branch", "name": "main"},
}
```

This resource clones the repository into the container at session start. Use an Anthropic-hosted `anthropic_cloud` environment, because self-hosted sandboxes don't clone GitHub repositories.